**Frame drops, tearing and extra code in Zoom video rendering on Windows**

Dropped frames caused by CPU-heavy YUV conversion, tearing or artifacts that may appear with manual rendering, a larger amount of code to maintain, and slower performance than the Canvas API: these are the four costs that the `video-sdk/windows` skill of the partner-built Zoom plugin for Claude attaches to one rendering approach. They apply when an application using the Zoom Video SDK for Windows takes raw YUV420 frames and draws them itself, which is the approach known as the Raw Data Pipe.